Never assume that nothing was removed when a Compliance API delete answers 503. For projects and files in the new projects experience, the outcome can be unknown: part or all of the deletion may have happened, and the call should be retried as after a timeout. That uncertain case is the 503 that carries no error code. Routine exponential backoff is ruled out for a different pair, recognizable in `error.details.error_code` as `organization_data_location_unknown` or as `deletion_not_run` with the `x-should-retry: false` header.